The `quickbooks` skill, part of the Windsor.ai for Finance plugin for Claude, analyzes and updates QuickBooks Online through Windsor.ai. It is meant for cases where the user asks about QuickBooks income, expenses, profit and loss, invoices, bills, payments, accounts or vendors.